Recruiters at a staffing agency are tired of setting up interview calls by hand, so their automation specialist plans a bot that creates Zoom meetings for them. He also wants an unattended script that updates meetings with nobody logged in.

Both jobs get the same recommendation in the scopes reference of the Zoom plugin, a partner-built Claude plugin in the anthropics/knowledge-work-plugins repository. For backend automation with no user login, and for a bot that creates meetings for users, it points to Server-to-Server OAuth with a scope (a permission defining what the app can access) such as `meeting:write:admin`.

Server-to-Server OAuth doesn't require user login and is intended for backend integrations. In the scope name, `meeting:write` covers creating, updating and deleting meetings, and the `:admin` suffix extends that to all users in the account.